**What problem is StudyFetch trying to solve? Isn't it just a quick homework answer generator?**

CEO and co-founder Esan Durrani rejects that description. In Anthropic's case study on StudyFetch, he said: "We're not just building a generator that solves one problem in three seconds. We're creating a platform where students spend hours actually learning and understanding the material."

The problem, as Durrani framed it, begins in college. In middle and high school a student's entire life is school, but college students start exploring internships and jobs and must balance them with academics. Help is often missing at the moment it is needed. "When it's 3:00 in the morning your professor isn't going to respond, you need help," he said, adding that this is when an AI tutor that answers any question becomes critical.